A security operations analyst already collects her own records of what the company's AI agents do. If the AI vendor also supplies signals, is one of the two redundant? Uber treats them as complementary. Its open-source product AI Detection and Response (ADR) gathers real-time telemetry in the agent harnesses Uber deploys. In an interview Anthropic published on October 13, 2026, Uber's Chief Information Security Officer, Philip Martin, said ADR complements Anthropic's safeguards. Uber has its own view of what is going on, plus output from Anthropic's classifier, and can integrate both into its overall detection environment, much like a traditional cybersecurity one. Martin said the enhanced data lets Uber detect when an agent is acting outside its bounds and respond in real time. The aim he described is assembling context to reach a decision as fast, and with as much certainty, as possible.